A principal investigator asks each trainee to think through how their project might change direction. One of them, a master's student in cancer biology, wants to know what she should actually hand in afterward.

If she works through the Decision Tree Navigation skill in Anthropic's bio-research plugin, the output is a Decision Tree Map. It has four parts: a visual map of the project's decision points, an update frequency schedule, criteria for each branch point, and a protocol for getting unstuck. A branch point is a place where alternative paths might emerge, and its criteria determine which branch to take.

The map is meant to be revised, since the skill holds that projects rarely unfold linearly and require frequent course correction. Updating the decision tree is one of the steps in the skill's weekly evaluation protocol.